The customizable example text in section 8.3.4 of the clinical trial protocol template in Anthropic's anthropics/healthcare repository places all adverse events (AEs) not meeting serious adverse event criteria, including local and systemic reactions, on the appropriate case report form (CRF). The form collects event description, time of onset, clinician's assessment of severity, relationship to study product, and time of resolution or stabilization. Only those with the training and authority to make a diagnosis assess relationship. All AEs on study are documented regardless of relationship and followed to adequate resolution.